Marek, a backend developer, has installed the Anthropic Python SDK with `%pip install "anthropic[vertex]<1"` and is staring at an empty cell. His team reaches Claude through Google Cloud's Vertex AI, and he was about to write his own wrapper for the connection.

He doesn't need one. The Anthropic Python SDK includes `AnthropicVertex`, a client class built specifically for Vertex AI. A client is the object through which his code sends requests to Claude. He imports the class and gives it two arguments, a region and a project ID:

```python
from anthropic import AnthropicVertex

client = AnthropicVertex(region="global", project_id="your-project-id")
```

Here the region is `"global"`, and `"your-project-id"` is a placeholder that Marek swaps for his real Google Cloud project ID. Requests then go out through `client.messages.create`.